**Finding out when a waiting workflow run will continue**

To learn when a dynamic workflow held by a claude.ai usage limit can continue, look at its progress line in the Claude Code task panel or at the header of the `/workflows` view; both give the time the limit resets. Dynamic workflows are scripts that coordinate many subagents. Desktop users need to leave the app open for the run to continue. In the Desktop Code tab (v2.1.319 or later), the waiting run is marked `Paused at usage limit`.